**Q: Our Messages API calls never use thinking, so I assume we can just leave it off on Claude Sonnet 5.6. And the one endpoint with a thinking budget carries over, right?**

Neither assumption holds. Thinking can't be disabled on Claude Sonnet 5.6. From any starting model, move code that runs without thinking to adaptive thinking at `low` effort, and raise its output limit (`max_tokens`). The effort level is set with `output_config.effort`, and its default on Claude Sonnet 5.6 is `medium`.

Thinking budgets need replacing too. If you are coming from Claude Sonnet 4.6, Sonnet 4.5, Sonnet 4, or Haiku 4.5, swap each budget for an effort level. Requests that still carry a thinking budget get an error from Claude Sonnet 5.6.